So that a security team can put the session's triage method, its way of sorting and ranking findings, to work afterward, participants keep the triage skill and the prompts from the session in ready-to-use form. A clear first step comes with them. These are the take-home items listed for the Cyber 101 virtual workshop that Anthropic presents with Tenex for security leaders.